**Ordering chunks by their performance across every search system**

When several search methods rank the same text chunks, the final order can reflect how each chunk placed in all of them, with no one scoring method deciding alone. Each chunk gets a combined score in which larger values indicate greater relevance, and the list is sorted from the top score down. This method is Reciprocal Rank Fusion (RRF), the ranking algorithm that unifies vector search and BM25 results in the hybrid RAG (retrieval-augmented generation) pipeline of Claude Academy's "Claude with Amazon Bedrock" course.